**I assumed I'd need to hand Claude a list of stores before it could plan my remodel around my taste. What do I really have to provide?**

The required context is your inspiration images. To build a renovation plan from design inspiration, Claude needs you to upload what you have saved: Pinterest boards, screenshots of interior design you love, or photos of specific elements that catch your eye. The Claude Academy example uses two JPEG files, a mood board screenshot and a product reference image.

A store list isn't among the required inputs. As optional context, Claude can search the web to find retailers that match your design style at different price points.